**Q: Moved from Claude Opus 5 to Claude Opus 5.6, never touched effort in either. Am I running the same configuration?**

You aren't. Claude Opus 5 and earlier Opus models default to `high` effort in the Messages API, whereas Claude Opus 5.6 defaults to `medium`, one level lower. A request with no `output_config.effort` has therefore dropped a level in the move. Teams coming from Claude Opus 5.5 need to check too: the default is `medium` on both, but a given level doesn't produce the same amount of thinking on Claude Opus 5.6 as it did on 5.5. In either case, retest the effort level on your own tasks, starting from an explicit `medium`.